A machine-learning engineer wants to try the same Mac task with a different Claude model, with more or less thinking, and with a cap on how many iterations the loop runs. He would like to do it from the command line.

The agent in the computer-use-best-practices quickstart (Anthropic's claude-quickstarts repository) accepts flags on `python -m computer_use`, and four useful ones are:

```
--model {claude-haiku-4-5,claude-sonnet-4-6,claude-opus-4-6,claude-opus-4-7}
--thinking {off,low,medium,high,max}
--max-iters N
--skip-preflight
```

`--model` picks one of four listed model IDs: `claude-haiku-4-5`, `claude-sonnet-4-6`, `claude-opus-4-6` or `claude-opus-4-7`. `--thinking` has five levels, from `off` through `low`, `medium` and `high` to `max`. `--max-iters` takes a number N. `--skip-preflight` takes no value; the preflight is the step that opens the macOS permission panes on the first run. The agent has full control of mouse, keyboard and screen, so these experiments belong in a disposable macOS VM.